**The engineer who created our IP allowlist write key left last month. I assume the key died with their account, and it only edits a list anyway, right?**

Both assumptions are wrong. In Claude Enterprise, an Enterprise Admin API key with the `write:ip_allowlist` scope continues to work after its creator leaves or changes role.

The access is also powerful. With the Claude Admin API's IP allowlist endpoints (beta, header `admin-ip-allowlist-2026-10-22`), a credential that can replace the list can widen it until every IPv4 address is admitted. It can do the opposite too, and block every system that the allowlist covers except its own. In a Claude Console organization, that includes production API traffic. Delete the key if you no longer use it.